Each month, an IT administrator at an architecture firm on Claude Enterprise is asked how much each employee used and spent. He wants to produce that answer from a Python script and manage groups and plugins from it as well.

The Admin API in the Anthropic Python SDK fits, starting at version 1.10.0 (2026-09-30). That release made the Organization API endpoints generally available (GA). It added Claude Enterprise analytics, spend limits, and RBAC (role-based access control) groups and roles to the Admin API, and it added per-user usage and cost reports to Admin API analytics. Plugins and Plugin Marketplaces arrived too, along with the ability to remove a plugin's org-wide installation setting.

The endpoint that lists spend limits came separately, in version 1.11.0, released the same day (2026-09-30). To list limits in his report, he needs 1.11.0 or later.